Setting a chemical formula or an exponent in a ReportLab PDF depends on how the text is placed. Text drawn directly on the canvas needs its font size and position adjusted by hand, with no Unicode subscripts or superscripts. Text in a `Paragraph` object takes XML markup:

```python
from reportlab.platypus import Paragraph
from reportlab.lib.styles import getSampleStyleSheet

styles = getSampleStyleSheet()
squared = Paragraph("x<super>2</super> + y<super>2</super>", styles['Normal'])
chemical = Paragraph("H<sub>2</sub>O", styles['Normal'])
```

Superscripts use the `<super>` tag and subscripts use the `<sub>` tag, following Anthropic's `pdf` skill in `skills/pdf/SKILL.md` of the anthropics/skills GitHub repository.